**SDK toolset classes: who does what**

The browser use tool and the computer use tool each gained a class, in beta, in Python SDK 1.12.0 and TypeScript SDK 0.132.0 on October 7, 2026. Responsibility is divided between you and the Claude SDK.

- **You** subclass one of the classes and write one method per tool, targeting your own browser or desktop automation.
- **The SDK** runs the tool loop, the URL and file policies you set for the browser, and your approval callback.